After years in management consulting, a new hire on a research desk starts the opening page of a first report on a company the way he always has, with a few paragraphs summarizing what follows. His senior analyst sends it back.

The report template in the initiating-coverage skill, in the equity-research plugin of Anthropic's anthropics/financial-services repository, explains the objection. It labels Page 1 the most important page of an initiation report and states that it "is NOT a traditional executive summary." The page is an "Investment Update" or "Company Update" page, with a specific institutional format used by professional equity research firms. That format uses a rating box in the top left corner, a prominent stock price performance chart as Figure 1, 3-4 detailed bullets, and a table of financial and valuation metrics at the bottom.